**Design-review checklist: surface, aggregation and backbone**

A reviewer reading developability results from Anthropic's Binder Gauntlet skill, which designs and checks de novo miniprotein binders, can confirm these items against the skill's developability reference.

**Charge patches**
- Charges were placed only on exposed side chains (relative solvent-accessible surface area > 25%): +1 for K and R, +0.1 for H, −1 for D and E.
- Exposed charged atoms were clustered by distance, such as single-linkage at 6–8 Å.
- The largest positive and largest negative patches each have a residue count and a solvent-exposed area in Å².

**Hydrophobicity by face**
- The hydrophobic-patch calculation and the SAP-like score (a per-residue measure of exposed hydrophobicity) each appear twice, for interface residues within 4–5 Å of the target and for the non-interface surface.
- A hydrophobic interface is accepted; a large hydrophobic patch on the free surface is flagged for aggregation and non-specificity.
- The interface hydrophobic fraction is given. BindCraft, the reference notes, keeps binder surface hydrophobicity < 35%.

**Aggregation-prone stretches**
- Flagged windows are high in both Kyte–Doolittle hydrophobicity (window 5–7) and β-propensity, and are not buried.
- The result either names the predictor that ran (Aggrescan3D, CamSol, TANGO/WALTZ or NetSolP) or says "heuristic only".
- Licences are in place where required: TANGO, CamSol and NetMHCIIpan have academic/commercial restrictions, while Aggrescan3D standalone and NetSolP are openly distributed.

**Stability and designability proxies**
- Monomer re-prediction pLDDT and RMSD to the design are listed.
- ProteinMPNN/SolubleMPNN inverse-folding log-likelihood is listed, with an ESM-family pseudo-log-likelihood if available.
- After N backbone redesigns, median sequence identity and the number that refold are reported. High recovery and many refolding alternatives indicate a designable, robust backbone.
- Helix capping residues are present, and the model has no buried unsatisfied polar side chains in the core and no large internal cavities.